**I'm new to this. Leaving aside the tools for looking people up, which parts of the Brex integration for Claude deal with the money side, like cards, spending and getting paid back?**

Six of the ten tools in the Brex integration for Claude cover cards, expenses, limits, policy and reimbursements. Cards have two of them, get_card_by_id and list_my_cards. Expenses appear in list_my_expenses, and limits in list_my_limits. The policy tool is get_expense_policy, and the reimbursement tool is get_reimbursement_payout_date. Three of the six share the list_my_ prefix, while the other three start with get_. The four tools outside this group on the Brex listing in the Claude marketplace are for user lookups.